**What a user message can contain on Amazon Bedrock**

Three kinds of content can go into a user message for a Managed Agents session on Amazon Bedrock: `text`, `image` and `document`. In the beta API, text uses `BetaManagedAgentsTextBlock`, images use `BetaManagedAgentsBedrockImageBlock`, and documents use `BetaManagedAgentsBedrockDocumentBlock`. The union that gathers these three block types is named `BetaManagedAgentsBedrockUserContentBlock`.